**Unreadable managed settings sources**

A managed settings file, drop-in file, `managed-settings.d/` directory or MDM profile can exist and still be unreadable. When that happens and no admin source supplies a policy, Claude Code's response depends on the cause. If the operating system denied the read, as with a root-only file, every session starts without that source's policies; `/status` and `claude doctor` record the failure, and a run with `-p` also prints it to stderr. Any other read failure, such as an I/O error, makes every session exit at startup with a message to contact an administrator.